What format should grading criteria take? A craft-beer distributor's developer is sketching a nested config of scores and weights so an agent's rival-price report can be judged.

Claude Managed Agents asks for less. In a `user.define_outcome` event, which has the agent's work graded and revised until it passes, a text rubric's `content` is a plain string, and a Markdown list works. This Python starter suits a competitor-pricing report and is meant to be tuned:

```python
STARTER_RUBRIC = """# Report rubric - starter, tune the criteria
- Output is a single `report.md` in /mnt/session/outputs/
- Every claim cites a source URL
- Includes a summary table with one row per competitor
- Prices are current as of the run date and each row says where it was read from
- No placeholder text, TODOs, or empty sections remain
"""
```

It is passed as `"rubric": {"type": "text", "content": STARTER_RUBRIC}`. Since the job reads live prices, the agent also needs `web_search` and `web_fetch` enabled.